Intuit Accountant Suite is a Claude plugin for accountants that launched in beta in the U.S. on December 8, 2026. It lets an accountant manage all clients' books in one place while applying the firm's own standards of practice. Claude can help with routine work such as categorizing transactions and reconciling statements, and the accountant approves changes before they are saved.